A graduate student has been sent a data-cleaning script by another lab and wants to run it confined on a fresh machine where she has configured nothing. She wonders whether she must write a rules file first, and what the script may do if she doesn't.

With Anthropic's Sandbox Runtime (srt), the settings file is optional. When there is no file at `~/.srt-settings.json`, the `srt` command runs with built-in defaults: no network access, no writes outside the default write paths, and unrestricted reads.

For her script, that means downloads and uploads are blocked and writing is limited, but reading is not limited at all. To keep a folder out of the script's view, she needs a settings file with a `denyRead` entry. The defaults apply only when the file is absent. A file that exists but is empty, unreadable or invalid makes srt exit with an error.